**Q: If I never set `display`, do I get thinking summaries? Need a yes or no.**

Neither answer holds everywhere, because each Claude model has its own default. `display` is the setting inside the `thinking` request field that controls how much of Claude's reasoning the response shows. Many models default to `"omitted"`: the thinking block has a signature but no text. To get summaries, set `display` to `"summarized"` instead of relying on the default.

Even with `"summarized"`, Claude Opus 5.6 and Claude Sonnet 5.6 can return an empty block. An empty block with a signature is valid, so send it back like any other.

Two more values need a beta. `"updates"` requires `thinking-display-updates-2026-08-18`. `"titles"` requires `thinking-display-titles-2026-12-01`, and it yields titles only on streaming requests and not for every block.